`AnalyticsArtifactActivity`, the artifact-creation object of the Claude platform's organization Analytics API, reports Claude Code and Cowork artifacts under the MIME type `text/html`. Those artifacts are counted from 2026-08-17 onward. For days before that date, the data contains claude.ai chat artifacts only, so artifacts from Claude Code and Cowork do not appear in the earlier counts.